DXC's workers' compensation Smart App, a purpose-built agent running on Claude, reached a working state in eight hours, according to DXC executive Bill Pieroni. The app handles pre-injury average weekly earnings, the figure that determines an injured worker's payments during recovery. Pieroni recalled the inputs in Anthropic's DXC customer story: "We fed Claude the regulations, the legislation, documented rules, our system algorithms, and our own DXC calculators."